A developer called Jonas likes to fix things in place. He wants to edit his agent's saved login so that it points at a different server address, and he asks why the project he copied discards the old login and makes a new one.

Some fields cannot be edited. On a Claude Managed Agents `mcp_oauth` vault credential, the stored OAuth login for an MCP server, three values are immutable: `mcp_server_url`, `token_endpoint` and `client_id`. Once the credential exists, they stay as they were created.

That is why the Sentry triage quickstart in Anthropic's claude-quickstarts repository replaces the credential rather than updating it. Its path is to archive the existing credential with `ant beta:vaults:credentials archive`, re-run `./agents/setup.sh`, and approve in the browser, which creates a new credential in the vault.